Which regimes actually bind a company, whether GDPR, CCPA, HIPAA or others, is written down as its regulatory footprint, with anything inapplicable left off. Next to that go the kind of company it is, its main role (controller, processor or both), the regions holding its data, the privacy team's headcount, its data protection officer or the words "no formal DPO", the person escalations go to, and open regulatory matters. Anthropic's privacy-legal plugin, in the claude-for-legal repository, collects all of this under the "Who we are" heading of its practice profile template.